Converse and InvokeModel, two Amazon Bedrock APIs for calling Claude, are more restricted than Bedrock's overall support suggests. Converse takes no mid-conversation system messages (system messages sent after a conversation has begun). InvokeModel takes them on fewer models than the general list, excluding ARN-versioned models and older Mythos models. InvokeModel also has a limit on tools: according to the docs, mid-conversation tool changes, a beta feature, do not work through it.